How to Apply is the seventh and last part of a job post in the Job Post Structure Guide, a reference file of the job-post-builder skill in Anthropic's Small Business plugin. The guide's instruction for it is short: "One clear sentence. Link or email. No hoops." The post therefore ends by telling candidates where to apply, with no extra obstacles attached.